**Listing the contents of a memory store (Claude Managed Agents, Python SDK)**

In Claude Managed Agents, a memory store is a workspace-scoped collection of small text documents that persists across sessions. Each document is a memory, located at a path such as `/notes/a.md`. Memory stores are in public beta under the `agent-memory-2026-07-22` header, which the SDK sets automatically on `client.beta.memory_stores.*` calls.

A call to `client.beta.memory_stores.memories.list` yields two kinds of entry. A `Memory` has `type: "memory"` and stands for an actual document. A `MemoryPrefix` has `type: "memory_prefix"`, holds nothing except a `path`, and plays the part of a directory when the listing is hierarchical. Since both kinds arrive in one stream, a loop checks `type` before touching document fields:

```python
for m in client.beta.memory_stores.memories.list(store.id, path_prefix="/"):
    if m.type == "memory":
        print(f"{m.path}  ({m.content_size_bytes} bytes, sha={m.content_sha256[:8]})")
    else:  # "memory_prefix"
        print(f"{m.path}/")
```

Three parameters shape the result. The first, `path_prefix`, narrows the listing to one part of the store and should end in a slash: `"/notes/"` selects `/notes/a.md` and leaves out `/notes_backup/old.md`. The second, `depth`, limits how far down the tree the walk proceeds. The third, `view`, decides how much of each item comes back. Its default on `list` is `"basic"`, which is metadata only, and that is enough for the loop above because it prints just the path, size and hash. Setting `view="full"` adds each memory's `content`.